`claude-code` and `claude-code@latest` are the two Homebrew casks for Claude Code. The `claude-code` cask tracks the stable channel, so it typically runs about one week behind the latest release. The `claude-code@latest` cask installs the newest version instead.

```bash
# Stable channel, typically about one week behind
brew install --cask claude-code

# Newest version
brew install --cask claude-code@latest
```